An engineering manager, Kofi, notices that his release assistant sometimes doesn't think to look for a Jira tool even though one is connected. He has been pasting "you have Jira tools" into each prompt by hand.

The Claude Agent SDK offers a steadier place for that hint. His agent uses tool search, which defers tool definitions and lets the agent search for them on demand. Adding a system prompt section that lists the available tool categories gives the agent context about what kinds of tools it can search for. A sentence like "You can search for tools to interact with Slack, GitHub, and Jira." serves this purpose. Kofi passes it in the `systemPrompt` option of `query()` in TypeScript, or `system_prompt` in Python, using the `claude_code` preset with `append` so the text extends the preset's prompt.